While reviewing a teammate's pull request, Mei Ling sees a server branch meant to tell the client "not done yet, I need more from you." It returns only this:

```json
{ "resultType": "input_required" }
```

The intent matches `InputRequiredResult` in the Model Context Protocol (MCP) 2026-07-28 schema, which a server sends to indicate that additional input is needed before the request can be completed. The object as written is invalid, though. Both `inputRequests` (the map of requests the client must fulfill) and `requestState` (a string) are individually optional, but at least one of them MUST be present.

Mei Ling asks for a fix: the branch has to include `inputRequests`, or `requestState`, or both. She also suggests a test that rejects any `InputRequiredResult` missing the two fields at once.